The `product-analytics` skill, part of the Windsor.ai for Web Analytics plugin for Claude, reads web and product analytics data through Windsor.ai. Its listing names eight tools that it draws from: Microsoft Clarity, Matomo, Plausible, Piwik PRO, Yandex Metrica, Adobe Analytics, Amplitude and Mixpanel. The data it reads includes visits, pageviews and sources.